**"organization_id differs from the value that Terraform's state keeps"**

This message, like "Instance cannot be destroyed.", can stop the Terraform apply for a Google Cloud bucket used as Claude's customer-owned storage in Enterprise Frontier Safeguards (beta). The fix for both is to pass the values from your first apply, as in the sample command below. If that first apply used the wrong `organization_id`, leave everything unchanged and contact your Anthropic account team.

```bash
terraform apply \
  -var "project_id=acme-claude-storage" \
  -var "project_number=123456789012" \
  -var "organization_id=8a3f2c1e-5b7d-4e9a-a1c6-2f4e8d0b7c35" \
  -var "bucket_name=acme-claude-retention" \
  -var "region=us-east5"
```